System prompt validation in the plugin-dev agent-development skill sets a required length and a preferred length for the Markdown body of a Claude Code plugin agent's file. The prompt must be 20-10,000 characters long, and 500-3,000 characters is described as best. On structure, the skill asks for three things to be clear: the agent's responsibilities, its process and its output format.